**`ccr_agent_created` through `ccr_agent_deleted`**

`ccr_agent_created` is recorded in the Activity Feed when a Slack channel or workspace is set up for Claude Tag. `ccr_agent_slack_binding_created` marks one being set up and tied to its Slack IDs. `ccr_agent_updated` reports that a setting changed, and `ccr_agent_deleted` reports removal. In these names an agent is the channel or workspace. The Claude Tag API, one way to cause these events, is in beta for Claude Enterprise organizations only.